# Worked Example: A File Size Report on Claude Platform on AWS

A developer wants a table with the name, type, size and creation time of files on Claude Platform on AWS. List Files (`GET /v1/files`) returns this information as FileMetadata objects in the `data` array.

The AWS request goes to the regional host `aws-external-anthropic.$AWS_REGION.api.aws`. It is signed with SigV4 using the access key and secret, includes the session token, and names the workspace in `anthropic-workspace-id`:

```bash
curl https://aws-external-anthropic.$AWS_REGION.api.aws/v1/files \
    -H 'anthropic-version: 2026-10-21' \
    --aws-sigv4 "aws:amz:$AWS_REGION:aws-external-anthropic" \
    --user "$AWS_ACCESS_KEY_ID:$AWS_SECRET_ACCESS_KEY" \
    -H "x-amz-security-token: $AWS_SESSION_TOKEN" \
    -H "anthropic-workspace-id: $ANTHROPIC_AWS_WORKSPACE_ID" > files.json
```

A `jq` filter turns the saved response into rows:

```bash
jq -r '.data[] | [.id, .filename, .mime_type, .size_bytes, .created_at] | @tsv' files.json
```

The field limits set the column definitions. An original `filename` runs from 1 to 500 characters and a `mime_type` from 1 to 255. Sizes in `size_bytes` start at 0, and `created_at` is an RFC 3339 datetime. The report skips `type`, which is `"file"` for every entry, as well as the optional `downloadable` and `expires_at` fields.

Since the request sets no `limit`, this table covers one page at the default size of `20` items.

If the response is an error instead of a list, the developer prints its code:

```bash
jq -r '.error.details.error_code' files.json
```

With HTTP status 400, List Files can report `organization_on_hold`, `cmek_key_network_blocked`, `cmek_key_disabled` or `claude_code_key_creator_not_member`. General HTTP errors are possible as well.